# Bundle Domains in Claude Tag and how they are changed

The Claude API has a set of beta organization endpoints for Claude Tag, and one of the objects they manage is the Bundle Domain. A Bundle Domain is a network rule that belongs to a Bundle. It either allows or blocks requests in the sessions that can use that Bundle. In the API its object is called `BetaClaudeTagBundleDomain`, and its `type` field reads `"bundle_domain"`.

An existing rule is edited with the Update Bundle Domain endpoint:

```
POST /v1/organizations/claude_tag/bundles/{bundle_id}/domains/{domain_id}
```

Two identifiers in the path locate the rule. The `bundle_id` names the Bundle and begins with `capp_`, while the `domain_id` names the Bundle Domain and begins with `apr_`. After the update the rule still has the same identifier.

The request body has two parameters, both optional. The `action` parameter says what happens to the requests, and `match` says which requests are covered. The update is partial, so a field that the request omits keeps its current value. This holds for fields nested inside `match` as well: a body that contains only `match.hosts` leaves the methods, paths and ports alone. There is one exception. A request that changes `action` must also send `ports`, `methods`, and `path_patterns`.

A successful call returns the `BetaClaudeTagBundleDomain` object. The example 200 response contains `id`, `action`, `bundle_id`, `created_at`, `match`, `read_only`, `type`, and `updated_at`. Its `match` object holds `condition`, `hosts`, `methods`, `path_patterns`, and `ports`.